**`EAGAIN` on a Claude Code self-hosted runner**

`EAGAIN` is the error a refused call returns when Claude Code sessions on a self-hosted runner reach a process and thread limit that they share. Its standard message is `Resource temporarily unavailable`. At that point the kernel refuses new processes and threads, so commands, builds and tests in any of the sessions under the limit can fail. The runner is the process that executes cloud sessions inside your network in a self-hosted environment, in public beta on Team and Enterprise plans.